Smart Money is one of the topics in the Polywhaler plugin for Claude, which tracks large trades (whale trades) on prediction markets. It covers three things: wallets ranked by Smart Money Score, what those wallets are buying, and net whale flow by category. Polywhaler's listing describes the scores as algorithmic estimates from public trading activity. They are not findings about any person and not financial advice.